Two new hires compare notes with Ingrid at the help desk. One was sent through the company's single sign-on again when first opening a desk session from a browser. The other saw no prompt on her phone and thinks something failed.

Both experiences are normal under Trusted Devices, the off-by-default setting on Pro, Max, Ultra, Team, and Enterprise plans that requires an enrolled device for Claude Code Remote Control. On first use of a device, a member might be prompted to sign in again through the normal flow, including SSO if configured, and that sign-in enrolls the device.

Enrollment can also happen without asking. Claude Desktop and the mobile apps can enroll when the member signs in. A browser can enroll when the member opens a Remote Control session within minutes of signing in. A browser with an accepted device-bound sign-in might not prompt either.